Daniel is tidying up years of Zoom chat clutter at a bicycle manufacturer. He wants an overview of the company's public channels, a way to find particular ones, and a look at the retention settings on the busiest channels.

Four account-level endpoints of the Zoom Team Chat API fit, as listed in the Zoom plugin's Team Chat reference in anthropics/knowledge-work-plugins:

```
GET   /chat/channels
POST  /chat/channels/search
GET   /chat/channels/{channelId}/retention
PATCH /chat/channels/{channelId}/retention
```

The first lists the account's public channels (`getAccountChannels`). The second searches a user's or account's channels (`searchChannels`), and it uses POST, not GET. The last two concern a channel's retention policy: GET reads it (`getChannelRetention`) and PATCH updates it (`updateChannelRetention`). All four sit under the tag Chat Channels (Account-level), even though none has a `{userId}` in its path.